**Q: I'd like a leaderboard of who's spending the most through our Claude apps gateway. Do I have to pull every row and sort it myself, or can I rank daily and monthly in one call?**

The gateway sorts for you, but one period at a time. Add `sort=spend_desc` to the admin API's effective endpoint, which reports each developer's resolved cap and period-to-date spend, and the top spenders come first. That sort requires exactly one `period[]` value, so you can't omit it or pass two:

```
GET /v1/organizations/spend_limits/effective?sort=spend_desc&period[]=monthly
```

For a daily ranking too, send a second request with `period[]=daily`; `weekly` is the third option. A page holds 20 rows by default, and `limit` accepts 1 to 1000.